**`instructions` isn't enough control for us. What's the next step up from the built-in dream?**

*We want to write the prompts ourselves and choose exactly what happens to each transcript.*

Build your own dream. The Claude Cookbook recipe "Dreaming with a dynamic workflow" shows how, at https://platform.claude.com/cookbook/managed-agents-cma-dreaming-with-a-dynamic-workflow.

The built-in Dreams feature of Claude Managed Agents, in research preview on the Claude API, runs a pipeline that reorganizes a memory store from past sessions, and you steer it with an optional `instructions` field. With the recipe's approach, the prompts and models are ones you choose. You also decide when the dream runs, which transcripts it reads, and what it does with them.